**Is the Claude API a fit for finding fields on scanned forms?**

*We want locations as well as text, and our backend only accepts structured data. Feasible?*

Yes. Claude can locate and label regions of an image, returning bounding boxes or points for form fields, tables, chart elements and UI components. That supports form extraction, OCR pipelines, chart parsing and UI element location. For machine-readable results, use structured outputs, a feature where you define a schema and receive JSON instead of prose. One workable design gives each detected element an `[x1, y1, x2, y2]` array, with field names of your choosing:

```json
{"fields": [{"label": "date", "box": [612, 88, 840, 121]}]}
```

Ask for pixel coordinates explicitly, and remember they refer to the image after any resizing by Claude.